**Q: My agent on Claude Fable 5.1 has a tool that hands back file contents as base64. After those calls I sometimes see `stop_reason: "refusal"`, though the task is ordinary. Which prompt tweak gets around it?**

Look at the tool rather than the prompt. Claude Fable 5.1 runs safety classifiers, and a tool that puts base64-encoded data into the model's context can set off a false positive, which is a block on a request that was actually benign. That block surfaces as `stop_reason: "refusal"`. The recommended fix is to remove such tools. Go through your agent's tool list, find each one whose output delivers base64 into the context, and take it out.